**I'd expect an Opus model to carry a bigger hidden tool prompt than Sonnet. How much bigger is it on Claude Opus 5.6?**

There is no difference between Claude Opus 5.6 and Claude Sonnet 5.6. When a Claude API request includes at least one tool, the API adds a system prompt that enables tool use, and with `tool_choice` set to `auto` or `none` that prompt is 285 tokens on both models. The 5.5 pair matches too: Claude Opus 5.5 and Claude Sonnet 5.5 each add 286 tokens under the same settings.

No count is listed for `any` or `tool` on these four models. The figures exclude your tool definitions and the `tool_use` and `tool_result` blocks, which add tokens of their own.